Tidying up an old assistant reply before resending it looks harmless, yet on a model such as Claude Opus 5.6 it can cost Claude its earlier reasoning or draw a 400 error. Thinking blocks remain valid only while everything ahead of them is unchanged, which covers `system`, `tools` and prior messages. Return each assistant turn to the Claude API unmodified and put anything new at the end. This add-only discipline is what preserved thinking, the feature deciding which blocks are usable, requires.